A graduate student connecting to her lab's workstation from Claude Desktop gets an error she can't match to any specific explanation. She needs a rule for deciding what to do next.

For SSH errors in Claude Desktop with no closer match, the wording decides the path. If the error is titled `Couldn’t connect to <host>`, where `<host>` is the machine's name, she checks whether it mentions a host key, the key a machine presents when you connect. If it does, she treats it as a changed or untrusted host key problem. A rebuilt machine presents a new key, but so does something intercepting the connection, so she checks the key before connecting again.

If that error says nothing about a host key, or Desktop shows `Connection failed:` with a short reason, or only `Connection failed`, her next step is to try the connection with `ssh` in a terminal.